**Questions and Answers on Zoom Meeting SDK Errors**

The answers below follow the Meeting SDK troubleshooting guide included in the partner-built Zoom plugin for Claude.

*The SDK returned error code 0. Did something fail?*
Not necessarily. In the Zoom Meeting SDK a code of 0 often means success, as with `SDKERR_SUCCESS = 0`. Look the value up in the SDK's enums before treating it as a failure.

*Authentication failed. Where should I look?*
Invalid credentials are the possible cause, so check the SDK Key and Secret.

*How does an expired token differ from an invalid signature?*
An expired token means the JWT (JSON Web Token) has grown too old, and generating a fresh signature resolves it. An invalid signature may mean the wrong secret was used, so the step there is to verify the SDK Secret.

*A participant hears nothing. What is the likely reason?*
Audio may not be connected, in which case the participant should join audio. When the issue is that the user is muted, check the mute state.

*Why is there an echo?*
The guide attributes echo to the absence of echo cancellation and suggests using headphones.

*What should I gather before asking Zoom for help?*
Collect the SDK logs, record the SDK version and the platform, and document how to reproduce the problem. Then contact Zoom Developer Support at https://devsupport.zoom.us/. Zoom's developer forum is at https://devforum.zoom.us/.